A junior counsel on the buyer's side of a software acquisition has a folder of documents that the target company shared for review. Her manager wants the problems pulled out, sorted by type and written up the way the department always writes them.

Anthropic's Corporate Counsel Plugin (`corporate-legal`, in the claude-for-legal repository) has a command for this in its M&A module:

```
/corporate-legal:diligence-issue-extraction [folder]
```

It reads documents from a virtual data room (VDR), the repository of deal documents used in diligence, and extracts issues in house format, organized by category. She replaces `[folder]` with the folder to be read. Because the extraction applies materiality thresholds, it does not read every document if the threshold says top N by value. The issue list is a draft, which an attorney reviews and verifies.